Two policies with similar names can exist on a managed computer: one for Claude Code and one for Claude Desktop. Although `sshConfigs`, `sshHostAllowlist` and `disableDesktopLocalSessions` change how Desktop behaves, they belong to Claude Code's managed settings, such as Claude Code's mobile device management (MDM) policy. With a Claude account sign-in, the keys are ignored in the other location, Desktop's device management policy, so an admin should leave them out of it.